A day of work cut to an hour is the result one customer reported for its management accounting and finance workflows. By that customer's account, Claude handles multiple spreadsheets, spots critical anomalies, and produces reports according to the customer's procedures. The claim was quoted by Anthropic when it announced the feature responsible, Agent Skills, which are folders of instructions, scripts, and resources that Claude loads when needed.